In the output template of the `capacity-plan` skill from Anthropic's Operations plugin, the Upcoming Demand table lists each project's start, end, resources needed in FTEs (full-time equivalents) and whether it is covered or a gap:

```markdown
| Project/Initiative | Start | End | Resources Needed | Gap |
|---|---|---|---|---|
| [Project] | [Date] | [Date] | [X FTEs] | [Covered/Gap] |
```

The Bottlenecks section then names oversubscribed skills or roles and time periods with a crunch.